A price-sensitive prospect should see a proposal that leads with total value and outcomes rather than fees alone, and one who is weighing robo-advisors should see the worth of planning and the relationship stressed. A concentrated stock holding is to be addressed directly. Tone also shifts among a retiree, a small business owner and a corporate executive. Claude receives these tailoring rules in Step 3, Customization, of the investment-proposal skill in Anthropic's GitHub repository anthropics/financial-services.